A staff engineer has collected long guides for dozens of task types, including vulnerability checks and documentation updates. He wants Claude Code to have that expertise, but most sessions need only a small part of it.

Skills fit this need. Anthropic explains that Claude Code skills use progressive disclosure: specialized workflows and domain knowledge are offloaded and loaded only when the task calls for them. Otherwise that material would compete for context space in every session. Anthropic gives two examples. A security review skill loads when Claude is assessing code for vulnerabilities. A document processing skill loads when a code change is made and documentation needs to be updated. The engineer can package each guide as a skill, which keeps it available on demand and out of sessions where it has no use.